**Q: Where does Claude Cowork actually do its work? I keep hearing about it, but I can't picture what it touches.**

Anthropic's Claude Cowork product guide calls Cowork "the place where work gets done," and it describes the product as meeting your work where that work already lives. The guide names three such places. The first is the local files and folders on your computer. The second is connected cloud apps, with Slack and Google Drive given as examples. The third is the browser, which Cowork reaches through Claude in Chrome.